Schema changes at a hotel group go through its database administrator, Farid, who runs them by hand. After his latest migration for the concierge-agent server, the new tables exist, but the startup log says `lacks privileges` and the page for flagged sessions hasn't appeared.

The role that the self-hosted Managed Agents servers connect with needs privileges on the new risk detection tables. The log text `could not be checked` signals the same need. Because Farid runs `cma-server migrate` himself, the fix has three steps:

1. Set `CMA_STORE__MIGRATE_GRANT_TO` to the servers' database role.
2. Run `cma-server migrate` as the role that owns the tables.
3. Restart the servers.

The variable names the servers' role, while the command runs as the table owner. On Kubernetes, the counterpart is `migrate.grantTo` in the values file.